In Claude API latency work, a quality bar is the eval score that a faster version of the application has to reach when the change could alter the model's answers. By default, it sits at today's score: the new setup must do no worse, allowing for ordinary run-to-run noise. A developer may decide that some loss is acceptable. The bar then becomes a floor, set at a number the developer supplies, and if no number is given, the eval's passing score serves as that floor.